**I've already written an improvement to the MCP docs, but I can't open a pull request because I'm not an organization member. How do I get it in, and do I get credit?**

Pull requests on the Model Context Protocol (MCP) specification repository can be opened only by members of the `modelcontextprotocol` GitHub organization, so a member or maintainer opens it for you.

First raise the change in an issue or in the relevant working group's channel. Then push your branch to a fork, or to a working group repository that you can write to. Each change should address a single concern, and the repository's `CONTRIBUTING.md` covers setup and checks. Link the branch in that issue or channel, and ask a member or maintainer to open a pull request that credits you. A change to the protocol itself needs a Specification Enhancement Proposal (SEP).